Hannah's project-tracking agent saves notes between sessions, and she wants her console to print one readable line each time it touches them. Her log currently shows a raw dict, and it sometimes leaves the target blank.

The notes go through the Claude API memory tool (`memory_20250818`, no beta header). A call to it carries a `command` field in its input. The commands that the client implements are `view`, `create`, `str_replace`, `insert`, `delete` and `rename`.

The Python logging helper in the Claude Cookbook's context engineering example (March 20, 2026) reads the command, then takes the target from `path` and falls back to `old_path`:

```python
if name == "memory":
    cmd = tool_input.get("command", "?")
    path = tool_input.get("path", tool_input.get("old_path", ""))
    return f"{cmd} {path}"
```

Here `name` is the tool's name and `tool_input` is the call's input. When neither key is present, the target is an empty string.